A bicycle repair chat lets riders send a new photo at each step. The developer notices that requests grow and replies slow down as a conversation lengthens, even on turns with no new picture.

The cause lies in how multi-turn conversations and agentic workflows run on the Claude API: every request resends the whole history. A base64-encoded image therefore contributes all of its bytes on each turn, which can raise request size and latency significantly.

Uploading each photo to the Files API fixes this. The history then holds a `file_id` reference, and payloads stay small however many photos pile up. In the Python SDK, with `f` opened in `"rb"` mode:

```python
file_upload = client.files.upload(file=("brake.jpg", f, "image/jpeg"))
block = {"type": "image", "source": {"type": "file", "file_id": file_upload.id}}
```

Amazon Bedrock and Claude Models on Google Cloud (Google managed) allow only base64 images, so the fix does not apply there.